**Being asked before Claude reads a colleague's artifact**

You hand Claude an artifact, a live claude.ai page published from Claude Code, that another person in your organization created, and Claude Code stops to ask before the Artifact tool reads it. One reason for that prompt is that the session is in plan mode. The tool doing the reading matters as well, because a read through WebFetch remains subject to WebFetch's own rules about prompting.